In both `cowork_metrics` and `chat_cowork_unified_metrics.sessions`, the session count `distinct_session_connector_used_count` can miss many Cowork cloud sessions. It belongs to connector usage in the Claude Enterprise Analytics API, and cloud sessions are the ones that run in Anthropic-managed environments instead of on the user's machine. Other connector undercounts in this API are tied to November 9 or December 14, 2026. This one is not tied to a date, and the value can be low for any day requested.